**I'm writing an allowlist of model IDs for a structured outputs service. Which Opus, Sonnet and Haiku strings belong on it?**

Thirteen IDs across those three families support structured outputs on Claude Platform, the feature set that makes responses follow your schema.

- **Opus:** `claude-opus-5-6`, `claude-opus-5-5`, `claude-opus-5`, `claude-opus-4-8`, `claude-opus-4-7`, `claude-opus-4-6`, `claude-opus-4-5-20251101`
- **Sonnet:** `claude-sonnet-5-6`, `claude-sonnet-5-5`, `claude-sonnet-5`, `claude-sonnet-4-6`
- **Haiku:** `claude-haiku-5-5`, `claude-haiku-4-5-20251001`

Two entries carry a date suffix, `claude-opus-4-5-20251101` and `claude-haiku-4-5-20251001`, so copy those in full. Several Fable and Mythos models support the feature too, should your allowlist extend beyond these families. Claude 5.5 and earlier models have their own structured outputs guidance.